Confidence and severity labels are the closing request of the coverage-first code-review prompt for Claude Opus 4.8, a prompt that asks the model to report every issue it finds. Instead of dropping a doubtful or minor finding, the model attaches its own assessment to it, and a later filter does the ranking. The wording is:

```text
For each finding, include your confidence level and an estimated severity so a downstream filter can rank them.
```